**Our Claude org ID is already in the Required organization list, so can I just flip on `enforceConsoleSignInOrgList` for Claude Desktop on 3P today?**

Not yet. Your Claude organization's ID does not cover Claude Console sign-in, so add the Claude Console organization's ID to the list first. Update every device as well: the key arrived in 5.11492.0, earlier versions ignore it, and on Linux an earlier version can reject the whole file. Warn users that anyone holding a key saved by an earlier version has to sign in again. Check the syntax in your MDM profile, the only place where this key can be set. An unreadable value counts as on, and with enforcement on, a list that is `[]` or unreadable allows no organization.